Fatima is reviewing a colleague's Windows video client for an architecture firm. The shutdown path just returns from `main`, and she wants to suggest an orderly teardown, including the case where the user is still in a call.

The Zoom plugin's Windows example for the Zoom Video SDK, in Anthropic's knowledge-work-plugins repository, has a `Cleanup()` function for this:

```cpp
void Cleanup() {
    if (g_sdk) {
        if (g_inSession) {
            g_sdk->leaveSession(false);
        }
        g_sdk->cleanup();
        DestroyZoomVideoSDKObj();
        g_sdk = nullptr;
    }
}
```

`g_sdk` is the SDK pointer, and `g_inSession` is a flag that `onSessionJoin()` sets to true and `onSessionLeave()` sets to false. The order is `leaveSession(false)` only if still in a session, then `cleanup()`, then `DestroyZoomVideoSDKObj()`, and last, setting the pointer to null. The example calls `Cleanup()` after the message loop ends and also when joining fails.